**What happens when Claude Code's memory index grows too large**

Silent truncation of an oversized memory index gave way to an explicit error on July 14, 2026, when Claude Code 2.1.210 started flagging any memory write that left the index beyond its read limit. A day later, version 2.1.211 (July 15, 2026) stopped counting frontmatter and HTML comments toward the over-limit warning, so that only loaded content was measured. The index in both changes was the MEMORY.md file.